# Design note: the authorization server's part in plugin MCP sign-in for Claude Desktop on 3P

When a plugin brings an OAuth-protected remote MCP server to Claude Desktop on 3P (third-party), several outcomes depend on the authorization server and not on Claude Desktop's settings.

**Registration and redirect.** The message "Claude couldn't sign you in to `<server-name>` through this plugin." points to this server. Confirm that it has a registration endpoint and that it accepts this redirect URI:

```
claude://claude.ai/mcp-auth-callback/sdk
```

**Consent page headers.** The `claude://` link has five minutes to reach Claude Desktop. Otherwise the user sees "Sign-in for `<server-name>` timed out." A `Content-Security-Policy` header can cause this when its `form-action` directive doesn't allow `claude:`. The header may come from the authorization server or from a proxy in front of it, so review both. The browser can block the link silently. The device is another possible cause, if a browser policy blocks `claude://` links or the user doesn't let the browser open the app.

**Hosts outside the lists.** The administrator settings `allowedPluginMcpServers` and `deniedPluginMcpServers` match only the MCP server's own `url`. Sign-in, registration, and token requests go to hosts that the lists don't check, and the server's OAuth metadata or the plugin's `.mcp.json` can direct them to other hosts.

**Revocation.** Blocking a server or removing its plugin stops new sessions from connecting. Existing sign-ins stay on users' devices unrevoked, and an administrator ends them by revoking them at the authorization server.